Every morning at nine, a mobile app developer named Priya has to tell her team what she did yesterday, and most mornings she scrolls back through her own chat messages trying to remember. The partner-built Slack plugin in the GitHub repository anthropics/knowledge-work-plugins has a command for this chore. It is called `standup`, it lives in the file `partner-built/slack/commands/standup.md`, and its description reads "Generate a standup update based on your recent Slack activity".

Because Priya's work already leaves a trail in Slack, the command has Claude identify her, search her recent messages, sort them into themes, read threads for context and format a short update for her to review. The plugin works with Cursor IDE and Claude Code, and it needs a Slack workspace where the admin has approved MCP integration.